**Approving Microsoft 365 in Claude once for a whole tenant**

Colleagues in a Microsoft Entra tenant can sign in to Claude's Microsoft 365 connector without ever meeting a consent prompt if a Global Administrator has already approved it for everyone. An administrator with a Claude account can do this while connecting normally. After clicking "Connect," selecting "Work or school account" when prompted, and signing in, the administrator ticks the box to grant access on behalf of the whole organization and accepts the permissions. This route is called consent through Claude.